**Decision guide: poll, stream or combine both for Managed Agents events in Java**

The Anthropic Java SDK offers two ways to read the events of a Claude Managed Agents session, both under `client.beta().sessions().events()`. A reconnecting client uses them together.

**Choose polling when listing the recorded events is enough.** `list` with `autoPager()` walks the session's events, and `event.type()` gives the type of each:

```java
for (var event : client.beta().sessions().events().list(session.id()).autoPager()) {
    System.out.println(event.type() + ": " + event);
}
```

**Choose streaming when you want output as it arrives.** Iterating the stream directly needs Java SDK 3.3.0 or later. The loop below prints the text blocks of agent messages. It ends on an idle event, unless the stop reason is `requires_action`, which means that the session awaits your answer to a paused tool call. Those answers belong at each call's own event and are omitted here.

```java
try (var stream = client.beta().sessions().events().streamStreaming(session.id())) {
    for (var event : stream) {
        if (event.isAgentMessage()) {
            event.asAgentMessage().content().forEach(block ->
                block.text().ifPresent(textBlock -> System.out.print(textBlock.text())));
        } else if (event.isSessionStatusIdle()) {
            if (!event.asSessionStatusIdle().stopReason().isRequiresAction()) break;
        }
    }
}
```

**Combine them when rejoining a session already in progress.** Order matters in this case. Call `streamStreaming` first, so that live events buffer. Next read the history through the same `list(...).autoPager()` call used for polling, noting each event ID. Start iterating the stream only after that, and pass over any event whose ID the history already supplied.